**Q: After an ultrareview finishes I've been copy-pasting the results into the pull request so my teammates can see them. Surely Claude Code can do that part?**

It can, when the target is a pull request on `github.com` and you're on Claude Code v2.1.227 or later. Ultrareview is the deeper cloud review started with `/code-review ultra`, and Claude can post its finished findings to the PR as a comment. That comment comes from your own GitHub account.

The `--post` flag helps here: on an `ultra` review of a `github.com` pull request, it preselects posting in the launch dialog. It has the same v2.1.227 minimum. Ultrareview itself needs claude.ai account authentication, among other requirements.